**Q: I dropped a `CLAUDE.md` at the top of my plugin so that Claude picks up my instructions when it's enabled. Now the validator warns about it. Shouldn't that file be loaded?**

It isn't. Claude Code doesn't load a `CLAUDE.md` at a plugin's root as context, and `claude plugin validate` warns when it finds one there.

The way to ship instructions that load into Claude's context is a skill. Skills live by default in the plugin's `skills/` directory, with one `<name>/SKILL.md` file per skill. Move the text out of the root `CLAUDE.md` and into such a file:

```text
deploy-tools/
└── skills/
    └── deploy/
        └── SKILL.md
```